An animal shelter's adoption app has a long Python program that pulls fields out of application PDFs. The developer hesitates to give it to Claude, fearing that hundreds of lines of code will crowd out the conversation with the volunteer.

An Agent Skill avoids that cost. A Skill is a set of instructions in `SKILL.md`, plus optional bundled files and executable scripts. Claude can run a bundled script without loading its source into the context window. An instruction file such as `forms.md` only has to reference the script:

```markdown
Run this script from this file's directory:
`python ./extract_fields.py <input.pdf> <fields.json>`
```

Running is the most common way to use a bundled script, and it is preferred for most utility scripts because execution is more reliable and efficient. Reading a script as reference is the alternative for complex logic, so the instructions should state which one is meant.